**Code review: building and reading a Claude Message Batch in Python**

A pull request submits questions about one document through the Message Batches API, using the Anthropic Python SDK and `claude-opus-5-6`. The submitted version:

```python
requests = [
    Request(
        custom_id=f"analysis-{i}",
        params=MessageCreateParamsNonStreaming(
            model="claude-opus-5-6",
            max_tokens=16000,
            messages=[{"role": "user", "content": large_document_text + question}]
        )
    )
    for i, question in enumerate(questions)
]
batch = client.messages.batches.create(requests=requests)

answers = [r.result.message for r in client.messages.batches.results(batch.id)]
```

**Comment 1: move the document into a cached system prompt.** Batches support prompt caching. Define one list and pass `system=shared_system` in each request, leaving only `question` in the user message:

```python
shared_system = [
    {"type": "text", "text": "You are a literary analyst."},
    {"type": "text", "text": large_document_text, "cache_control": {"type": "ephemeral"}}
]
```

Every request in the comprehension then shares an identical system prompt.

**Comment 2: a step is missing.** The workflow runs prepare, `create`, poll, `results`. This code skips polling. Call `client.messages.batches.retrieve(batch.id)` repeatedly until `processing_status == "ended"` before reading outputs.

**Comment 3: use the IDs you assigned.** The indexed `custom_id` values are good, but the list of answers discards them. It also assumes that every request succeeded and keeps whole messages where text is wanted. Suggested replacement:

```python
answers = {}
for result in client.messages.batches.results(batch.id):
    if result.result.type == "succeeded":
        msg = result.result.message
        answers[result.custom_id] = next((b.text for b in msg.content if b.type == "text"), "")
```

The type check filters out other outcomes, and `result.custom_id` links each answer to its question. The generator expression returns the first `text` block's content, with `""` as the default if none is present.